The 25-child-thread limit in Claude Managed Agents (beta) doesn't count threads that the server creates for a dynamic workflow run. Those threads can be listed, read and streamed like any child thread of the session, but they use none of the 25. A run has a thread limit of its own, and going over it ends the run with `result.error.type` `thread_limit_error`.